Streaming changes when a Claude application receives output: the model begins sending its response back before the complete text exists. Users watch the answer appear in real time, which can significantly improve perceived responsiveness. The application is also free to act during generation. It can process output as it arrives, update its user interface, or carry out other tasks in parallel.